**Our math-tutor app on the Claude API has a spinner, then the answer pops in. The designer wants a "here's what I'm considering" panel that fills up first. What's that feature called?**

Look for streaming thinking summaries. With it, a Claude API application displays a summary of Claude's thinking as that summary arrives, and displays the answer afterward. That order matches your designer's mockup: the panel fills first, and the solution follows. Label the panel accurately, since what it shows is a summary of the thinking. Anthropic has a Claude Platform example by that name, "Streaming thinking summaries," with a sample and its result.